Lucía maintains a repository with firm habits: tests live in a particular folder, and every pull request has to include certain items. She has been pasting the same reminder into each bug-fix request she sends Claude in her team's channel, and teammates forget to do so.

Claude Tag can be taught a repository's conventions once. Claude can then follow them every time it works in that repository. Suitable conventions include where files go and what a pull request must include, which are exactly the two things Lucía keeps repeating. After she teaches them, a teammate's request can stick to the bug itself, the repository name and a stopping point, such as once a draft pull request is open and CI passes.